**Q: I figured a tighter schedule would be more resilient to rate limits. Mine fires every 15 minutes on self-hosted Claude Managed Agents, yet I never see a retry. Bug?**

That's the expected behavior. A schedule that runs more often than hourly gets no retries when a run meets a temporary error such as a rate limit, and every 15 minutes falls in that group.

Retries apply to the other schedules, such as hourly or nightly ones. For those, your server retries the run every 2 minutes for up to an hour after a temporary error. If you want a scheduled deployment's runs to be retried, give it a schedule that doesn't run more often than hourly.